Before launching a spreadsheet add-in on Claude Sonnet 5.6, its developer writes down three worries. The assistant should fix only the formula the user pointed at, it should spend little time deliberating on simple requests, and it should respect the add-in's rules about how answers are laid out.

All three are topics in "Prompting Claude Sonnet 5.6", Anthropic's model-specific guide for that model. It addresses effort, reducing thinking, unrequested changes, research and long agent tasks, computer use, progress updates and reports, system prompt rules, formatting instructions, and safeguard refusals.

The formula worry matches unrequested changes. The deliberation worry matches effort and reducing thinking. The layout worry matches system prompt rules and formatting instructions. The developer reads this guide first and then applies the general techniques in "Prompting best practices", which hold for current Claude models except where a technique names a model.